**`endpoint.url_validation`**

`endpoint.url_validation` is the event name under which Zoom's URL validation challenge arrives, and answering it is required for new webhook subscriptions. The meeting-events example in the partner-built Zoom plugin (anthropics/knowledge-work-plugins) replies with JSON holding two fields: `plainToken`, copied from `req.body.payload.plainToken`, and `encryptedToken`, the HMAC-SHA256 hex digest of that token keyed with the webhook secret.

```javascript
function handleUrlValidation(req, res, webhookSecret) {
  const hashForValidation = crypto
    .createHmac('sha256', webhookSecret)
    .update(req.body.payload.plainToken)
    .digest('hex');

  return res.json({
    plainToken: req.body.payload.plainToken,
    encryptedToken: hashForValidation
  });
}
```